A good TRES Finance rollup rule often needs no extra filter at all. Wallet, asset key, platform and direction, together with the `fees` setting, are enough to define most of these rules, which aggregate repetitive sub-transactions per day or month. Filters on methodIds, amount bounds, counterparty or `subtxType` belong in a rule only when its group is heterogeneous and the filter sharpens it, and `subtxType` especially should not be attached out of habit. That is the guidance Claude follows in tres-rollup-rules, a skill of the TRES Finance plugin for Claude Code.